**Claude User vs. Claude Admin on Claude Models on Google Cloud (Anthropic managed): what's the actual difference?**

The difference is the organization level. `roles/claude.user` (Claude User) can read, create and change workspace resources. `roles/claude.admin` (Claude Admin) keeps all of that and adds the permissions that are checked on your Anthropic organization. Those permissions matter for organization-level routes, which act on the Anthropic organization as a whole and not on a single workspace. Claude Admin is also the only one of the three predefined roles that lets a person open the Claude Console. Both roles are Google Cloud IAM roles, and you grant them on the project.